Role names on Claude Platform fall into three sets. Claude Console organizations use `user`, `claude_code_user`, `developer`, `billing` and `admin`. Claude Enterprise organizations (those on claude.ai) have a different set, and the API can assign only two of its roles, `user` and `managed`. Workspaces have four roles of their own, all prefixed: `workspace_user`, `workspace_developer`, `workspace_admin` and `workspace_billing`.